**Q: I'm brand new to Claude. Can it help me learn from Anthropic's own training material without me leaving the chat?**

Yes. Claude Academy, at academy.claude.com, is Anthropic's free learning site for Claude, and the Claude Academy connector brings it into your conversation. Once connected, Claude can search Academy's courses, tutorials, and use cases and read them for you in the chat. You might ask for a course on a topic, browse what exists for one product, or open a tutorial and work through it together. Every answer links back to academy.claude.com so that you can continue on the site. The connector is read-only, and it needs no account or sign-in.